**Q: I thought a Claude Code login lasted forever once I'd signed in. How would I even know if mine had run out or been turned down?**

A login can expire, reach a time limit or be rejected, and Claude Code reports each case with an authentication message that sends you to the `/login` command:

- Expired: `Login expired · Please run /login`
- Time-limited: `Login reached its time limit · Please run /login`
- Rejected: `Claude login not accepted · Run /login, then try again`

All three name the same command, and the last one also tells you to try again after you have logged in.